**Running calls from different session threads at the same time (Go)**

In the Anthropic Go SDK, the session tool runner and the environment worker handle calls one at a time by default. A Go developer who wants the calls of separate session threads to proceed concurrently needs a value greater than 1, or a negative number to remove the limit entirely. That value goes in `MaxConcurrentCalls`, which arrived for both components in anthropic-sdk-go 2.17.0 on 2026-12-01.